**Q: I've written handlers for the 400 errors on the Claude API call that removes a user from an RBAC group, and I thought those were the only special cases. Am I missing one?**

Yes, there is also a 403. The Remove RBAC Group Member endpoint can return the code `sandbox_egress_restricted` with HTTP status 403. It shows up in the response body as the value of `error.details.error_code`, the same place as the two 400 codes, `rbac_group_grants_owner_access` and `rbac_group_owner_access_unconfirmed`.

Beyond those three, `DELETE /v1/organizations/rbac_groups/{rbac_group_id}/members/{user_id}` may return the Claude API's general HTTP errors. The RBAC Groups API that includes this endpoint is available only to Claude Enterprise organizations.